**Q: New to batches here. I see something called `custom_id` in the Claude API results. Does Anthropic generate that for me, and can I reuse the same value for a few related requests?**

You create it yourself. In a Claude API Message Batch, `custom_id` is a string ID that the developer provides for each request. As for reuse, no two requests within the same Message Batch may share a value, because the ID must be unique for each request in that batch. If you have related requests, give them distinct strings such as `review-17-a` and `review-17-b`. The uniqueness matters because results may arrive out of request order, and `custom_id` is what tells you which request a given result line answers.